Amara's nightly Ruby job asks for a summary near the end of each run, yet some mornings there is none. She wants to know when the request gets dropped.

In the Anthropic Ruby SDK's beta tool runner, `#compact_before_next_turn` (`compact-2026-09-04` beta) only schedules a compaction, the swap of the messages for a summary. The runner skips a pending compaction with a warning in two cases:

- The run ends on a turn cut short with tool calls that never ran, for example with `stop_reason: :max_tokens`.
- With the resumption beta, the run ends on a turn whose last complete block is thinking or a server tool's call or result, unless she appended a message to the thread (the server-side conversation) after it.

The compaction is also skipped if the run stops at `max_iterations` or if her code calls `break` inside the block.